**Q: I'm new to this and trying to get a feel for the Backstory plugin before we add it to Claude. How many tools come with it, and which ones should I look at if I mostly care about accounts?**

Backstory's page in the Claude marketplace lists 18 tools. Five of them carry "account" in their names:

- `account_company_news`
- `ask_sales_ai_about_account`
- `find_account`
- `get_account_status`
- `get_recent_account_activity`

This grouping goes by name only, because the listing gives the tool names without a description of each one. The other 13 tools include a set named for opportunities, a set named for records, and four more.